**Does account research through ZoomInfo in Claude use my own data or only ZoomInfo's?**

It draws on both. The ZoomInfo connector for Claude runs deep account and contact research that combines ZoomInfo's market data with the user's own CRM (customer relationship management) and conversation history. ZoomInfo's listing in the Claude marketplace says this research is built for four uses: meeting prep, deal reviews, stakeholder mapping and relationship intelligence. An account executive preparing for a customer meeting, for instance, could request research on that account and have ZoomInfo's market data considered alongside the team's CRM records and past conversations.